**What Claude Code needs before going from ticket to pull request**

A team that wants Claude Code to look up a ticket and turn it into a pull request has to give it access to the tracker first. After that, a message such as `find the ticket about the login timeout in our issue tracker and open a PR that implements it` covers both the lookup and the implementation. The required access comes from adding the issue tracker in one of two ways: as an MCP server or as a claude.ai connector.